**Four signals that developers misread on user profiles**

A user profile on Claude Platform is the record, identified by a `uprof_` ID, that represents one end customer. Each assumption below draws a wrong conclusion from something the API shows.

**"`updated_at` is unchanged, so no restriction or ban has opened."** Anthropic reports restrictions and bans in `enforcement_status` and `enforcement_actions`, and changes to these don't reliably touch `updated_at`. The dependable method is to keep the last values of both fields and compare them with a fresh read.

**"It says `unrestricted`, so the customer is clear on AWS."** On Claude Platform on AWS, the enforcement fields shouldn't be relied on to report actions. A profile can show an open action, but it can equally show `unrestricted` with no entries in `enforcement_actions` while an action is open.

**"The workspace still lists the ID, so the profile wasn't deleted."** A profile attached to workspaces can be deleted only after they are archived, and each archived workspace retains the deleted ID in its `user_profile_id` field. The value can't be cleared. The user profile endpoints give the better evidence, since they return `404` for a deleted ID.

**"An inference request with the ID succeeded, so it's still valid."** Following a delete there is a window of up to about 10 minutes in which such requests can go through. Then the platforms that check the ID on every request begin rejecting them with a `400`. Whichever platform is in use, the deleted ID should no longer be sent.